# Worked example: Microsoft Entra ID sign-in for a Claude Code gateway

An administrator wants engineers on Claude Code v2.1.347 or later to reach the LLM gateway at `https://llm-gateway.example.com` with their company accounts.

**Registration.** The tenant already has a client for Claude Desktop. She registers a new public client for Claude Code anyway (a native client also qualifies) so either app's sign-in can be switched off alone, and she copies the client ID.

**Access.** Until an application is restricted, Entra ID admits everyone in the tenant. She restricts it and assigns the engineering group.

**Redirect.** Under **Mobile and desktop applications** she enters `http://127.0.0.1/gateway-sign-in/callback`. Had the portal refused it, she would have added it in the app manifest as a redirect URI for a public client. Okta and other exact-port providers would need a chosen port, as in `http://127.0.0.1:53180/gateway-sign-in/callback`.

**Settings.** Her `managed-settings.json` omits `redirectPort`, which an Okta setup includes:

```json
{
  "env": {
    "ANTHROPIC_BASE_URL": "https://llm-gateway.example.com"
  },
  "inferenceIdpOidc": {
    "clientId": "YOUR_CLIENT_ID",
    "issuer": "https://login.microsoftonline.com/YOUR_TENANT_ID/v2.0"
  }
}
```

**Token.** With these settings Claude Code presents an ID token in the `Authorization: Bearer` header, which her gateway accepts. A gateway that wanted an access token would need `bearerTokenType` and `scopes` added to `inferenceIdpOidc`.

**Validation.** The gateway checks each token's signature, issuer, expiry, and audience (the `aud` claim). It serves both apps, so it accepts the client ID of Claude Code or of Claude Desktop. For access tokens it would accept only the audience assigned to the gateway.